**Saved and unsaved agents behind session threads in Managed Agents**

Two kinds of agents are described when thread spawning is turned on in the Claude Managed Agents beta Sessions API. Predefined agents are saved agents, and their complete definitions appear in `predefined_agents`, an array of `BetaManagedAgentsSessionThreadAgent`. Inline agents are not saved, and whether the spawning agent may define them as it spawns session threads is reported by `inline_agents`, typed `BetaManagedAgentsMultiagentInlineAgents`. Both fields belong to the enabled subagents object, `BetaManagedAgentsSessionMultiagentSubagentsEnabled`.